A channel you build yourself for Claude Code is not on the approved allowlist while channels remain in research preview. To try such an MCP server locally and watch it push events into a session, start Claude Code with the development flag, as in `claude --dangerously-load-development-channels server:webhook`, where `webhook` is the server's name. If the message "blocked by org policy" appears, the organization admin needs to enable channels first.